**Q: Our model gateway doesn't use the `anthropic-messages` format, but it does serve a model in fast mode. Why won't self-hosted Claude Managed Agents let agents request it?**

Fast mode is off by default for a gateway in any format other than `anthropic-messages`, and the same default applies to `bedrock`. To turn it on, set `fast_supported` to `true` in that model's entry. Do this only when your provider really serves the model in fast mode. Otherwise an agent with `speed` set to `"fast"` can be saved, but its turns can fail.

If you ever move to `vertex`, this option goes away, because fast mode is not available with that provider.